**Q: Did `/code-review` in Claude Code ever get cheaper on tokens? Which release, and how?**

One such improvement came in Claude Code 2.1.196. The `/code-review` workflow had five separate cleanup finders, and that release merged them into one. According to the changelog, the merge cut token usage by roughly 25%. That number is an approximate figure reported by Anthropic for the `/code-review` workflow, and it is tied to this particular change of consolidating five cleanup finders into a single finder in version 2.1.196.